**Academy badge date: field name in Go, Java, PHP?**

*Several services, several SDKs.*

Each Claude Academy enrollment from the Admin API (one member's record in one course) carries `badge_issued_at`, which tells you whether and when the member got the course's badge. The spelling depends on the SDK language:

- C# and Go: `BadgeIssuedAt`
- Java: `badgeIssuedAt()`
- PHP: `badgeIssuedAt`

In the JSON response it looks like `"badge_issued_at": "2026-10-08T18:04:10Z"`. Use the field for badges only. Completion is a separate check, `status.type` equal to `completed`, since some courses have no badge and a badge can be deleted or revoked. The endpoint is limited to Claude Enterprise organizations without HIPAA readiness enabled.